# Design note: what a citation viewer for the Claude API has to accommodate

A team building an interface on the Claude API citations feature, which attaches document references to text blocks in a response and works on all current Claude models, needs its data model to match how citations arrive. Four properties shape the design.

**Blocks and citations are one-to-many.** A single text block may come with more than one citation, so the viewer stores a list per block. The Claude Cookbook's notebook, which uses `claude-sonnet-5-5`, shows this with a help-center bot for the fictional PetWorld. One passage of its answer is followed by `[1] [2]`, and the two numbers refer to separate sentences of the same article, "Order Tracking Information". Sharing a document title therefore does not make two citations duplicates.

**Highlights are whole sentences.** For a PDF, a citation covers one sentence or several together and nothing shorter. The highlight component should allow for multi-sentence spans and need not plan for single cited words.

**Page numbers start at 1.** PDF citations report 1-indexed pages in `start_page_number` and `end_page_number`. The value can be shown to readers as it is. If the viewer keeps pages in a zero-based Python list, it converts explicitly:

```python
if citation.type == "page_location":
    first_page = pages[citation.start_page_number - 1]
```

Here `pages` is the application's own list of rendered pages.

**Only text is a citation target.** Although images inside a PDF are processed, they cannot be cited at this time. The viewer can leave out any feature for outlining a cited figure and concentrate on locating `cited_text` on the referenced page.